**What does a student actually get back after a wrong answer in Pratham's Anytime Testing Machine?**

The student gets two things: a concrete explanation of the concept they missed, and a clear direction for what to study next. Claude generates this feedback within the Anytime Testing Machine, the practice assessment system of the education nonprofit Pratham. It takes the place of a wrong answer shown with no context. The Claude case study on Pratham notes that, in the settings where Pratham works, receiving a grade without explanation can be discouraging, and that Claude's feedback gives learners something specific to work with.